**Long-running session pattern (Claude Agent SDK hosting)**

The long-running session pattern is one way to host the Claude Agent SDK in production. It keeps persistent container instances running to serve ongoing work, and a single container often hosts multiple SDK processes. The pattern is best for agents that take autonomous action, serve content, or handle high-volume message streams. Typical workloads are an email agent that triages and responds to incoming mail, a site builder that hosts a per-user editable site through container ports, and a chat bot that handles continuous traffic from a platform like Slack.